Noor maintains a tool that turns her company's Claude activity log into readable sentences for the IT team's daily digest. One morning a line comes out as an unlabeled event about a phone login, with nothing to explain it, and she needs wording for it.

The record is an `anonymous_mobile_login_attempted` activity from the Compliance API feed. It records that an anonymous mobile login was attempted. She can list only these records:

```http
GET /v1/compliance/activities?activity_types[]=anonymous_mobile_login_attempted
```

The activity has no fields specific to its type. Besides `type`, it carries an `actor` object and the optional `id`, `created_at`, `organization_id` and `organization_uuid`. The two organization fields can be null, so Noor's template doesn't require them. Her new sentence says that an anonymous mobile login was attempted and adds the time from `created_at` when present.